Most clients of a grant-writing assistant passed review, but three small nonprofits didn't. The backend engineer routes all Claude traffic through one workspace and hoped to switch the safety-data arrangement off request by request for those three.

Enterprise Frontier Safeguards (EFS), in beta for customer traffic on select models, can't be toggled that way, because it applies to every request in a workspace that has it on. EFS lets eligible customers keep their safety data, encrypted copies of prompts and responses, in a bucket that the vendor or they hold. Customers who aren't eligible don't get EFS through the vendor.

The three nonprofits can still be served. The engineer sets up a separate workspace with EFS off and sends their requests there, while approved clients stay in the workspace with EFS on, each request carrying that client's user profile ID.